`buckets` is an optional map inside `storage` (the customer-owned storage control) when its `type` is `"enabled"`, in the Claude API's beta Update Google-Managed Data Controls request for Claude on Google Cloud's Agent Platform. Its keys are region codes such as `us` or `eu`. An object with `project_number` and `bucket_name` sets that region's bucket, `null` removes it, and a region left out keeps its bucket. A bucket can serve only one region, and at least one region must have a bucket while the control is on.

```json
{"storage": {"type": "enabled", "buckets": {"eu": null}}}
```

This body removes the `eu` bucket, so another region must still have one.